**Q: Our company is rolling out Claude Desktop on 3P and there's a Code tab. Is that a cut-down version of Claude Code, and do I need to configure it separately?**

It isn't a different engine. Code in Claude Desktop on third-party (3P) is the embedded Claude Code interface, and it runs the same Claude Code engine as the standalone CLI. What it adds is a graphical session manager.

You don't need to build a second configuration from scratch, because Code automatically inherits your Claude Desktop on 3P configuration. One condition is worth knowing: if a session also has Claude Code's own managed settings, Claude Code by default ignores the managed policy that Claude Desktop supplies, such as the sandbox.